On her first day with a freshly installed legal plugin, a junior product attorney tries to adjust her risk thresholds and is told she has not run setup yet. She wants to know why.

The `/product-legal:customize` skill in claude-for-legal tells Claude to start by reading two files: the plugin config and the shared company profile one level up.

```
~/.claude/plugins/config/claude-for-legal/product-legal/CLAUDE.md
~/.claude/plugins/config/claude-for-legal/company-profile.md
```

If the plugin config does not exist, or still contains `[PLACEHOLDER]` values, Claude is to stop and say: "You haven't run setup yet. Run `/product-legal:cold-start-interview` first — customize is for adjusting a profile you already have." Her fix is to run `/product-legal:cold-start-interview`, which builds the profile, and come back to customize afterward.